**Q: Secrets inventory time. After we self-host the Claude Managed Agents sandbox, which credentials get replaced and which get added?**

The credentials your application uses don't get replaced. Whatever it uses today to call Claude Managed Agents (beta), whether an API key, AWS credentials or Google Cloud credentials, carries over to the self-hosted setup. The addition is an environment key. You generate it in the Claude Console, and it's what your worker authenticates with, the worker being the program you run to execute tool calls. Leave that key off the inventory if you're on Claude Platform on AWS or Claude Models on Google Cloud (Anthropic managed): workers there use the platform's credentials instead. Separately, check whether the agent relies on environment variable credentials in vaults, since that feature stops working in a self-hosted sandbox.